What an AI such as Claude should contribute to a student's career depends on the task. When charting possible paths, it brings information, and the student adds values and knowledge of themselves. When a particular capability needs developing, it coaches. When the student looks for a job, it supports research and practice, and staying authentic is up to the student. These three areas, named career mapping, skill building and job searching, structure the "AI in career planning" lesson in Claude Academy's AI Fluency for Students course.